**A tenant-isolated `query()` call in the Claude Agent SDK (TypeScript)**

`query()` can apply four isolation options at once for a container shared by tenants: `cwd` sets the tenant's working directory, `settingSources: []` skips user, project and local settings, and `env` sets a per-tenant config directory and disables auto memory. Neither path may be readable by another tenant. Python passes the same choices as `cwd`, `setting_sources=[]` and `env` in `ClaudeAgentOptions`, with no spread.

```typescript
import { query } from "@anthropic-ai/claude-agent-sdk";

declare const prompt: string;
declare const tenantDir: string;
declare const configDir: string;

for await (const message of query({
  prompt,
  options: {
    cwd: tenantDir,
    settingSources: [],
    env: {
      ...process.env,
      CLAUDE_CONFIG_DIR: configDir,
      CLAUDE_CODE_DISABLE_AUTO_MEMORY: "1",
    },
  },
})) {
  // ...
}
```